Zoom Video SDK BYOS (Bring Your Own Storage) places each recording in the customer's Amazon S3 bucket under a fixed path, as documented in the Zoom plugin for Claude:

```
Buckets/{bucketName}/cmr/byos/{YYYY}/{MM}/{DD}/{GUID}/cmr_byos/
```

After the bucket name come the segments `cmr` and `byos`, then placeholders for year, month and day, then a GUID, and finally the `cmr_byos` folder.